A developer at a small podcast studio has a C++ Windows bot that already joins the studio's Zoom calls, and she now wants the meeting's sound delivered to her own code. The `zoom-meeting-sdk-windows` skill, part of the partner-built Zoom plugin in Anthropic's knowledge-work-plugins repository, shows how to capture raw audio with the Zoom Meeting SDK for Windows. She includes the audio helper header and writes a delegate, a class deriving from `IZoomSDKAudioRawDataDelegate` whose methods receive the audio. She then gets the helper and subscribes an instance of her delegate.

```cpp
#include <rawdata/rawdata_audio_helper_interface.h>

class ZoomSDKAudioRawDataDelegate : public IZoomSDKAudioRawDataDelegate {
public:
    void onMixedAudioRawDataReceived(AudioRawData* data) override {
        // Process PCM audio (mixed from all participants)
    }
    void onOneWayAudioRawDataReceived(AudioRawData* data, uint32_t node_id) override {
        // Process audio from specific participant
    }
};

IZoomSDKAudioRawDataHelper* audioHelper = GetAudioRawdataHelper();
audioHelper->subscribe(new ZoomSDKAudioRawDataDelegate());
```